Creating a Claude Tag Bundle and connecting a Slack workspace are tasks you can do in claude.ai, and the Anthropic Terraform provider lacks a resource for either. This holds for Claude Tag management through Terraform, which uses a beta API open only to Claude Enterprise organizations. Someone searching the provider for a way to connect Slack might land on a similarly named resource that handles Claude Platform workspaces. That unrelated resource is `anthropic_workspace`.